While building a proxy that inspects agent traffic, a network engineer collects two wishes. She wants Model Context Protocol (MCP) sessions to work differently on the wire, and she wants a full-featured general proxy framework that would serve her other applications too. She drafts one proposal for the group that handles checking and rewriting agent context.

Both wishes lie outside the scope of the MCP Interceptors Working Group. Changes to the transport-layer wire format or session model are owned by the Transports WG, so her first wish belongs there. General-purpose middleware or proxy infrastructure beyond what the MCP protocol requires is also excluded. What the group does cover are interceptors, the planned validators and mutators for context operations, including transport-level interception points and a common interceptor sidecar/proxy runtime, which was only Ideating as of the 2026-04-21 charter.